Added hosts count as tunnel clients on an MCP tunnel in Claude Enterprise, along with pods, and all installs together must have at most three clients. When the tunnel has two added hosts and you plan to change its certificate option, remove one added host first. Add the second install, the one with the new option, after that host is gone.